**Confirming that a Claude Tag channel setting really changed**

A later timestamp on a Slack channel isn't enough evidence. Setting changes made in Slack, in claude.ai or through the API advance it, but so can changes that never surface in a response. Read the channel again and look at its settings before recording a change. In the beta Claude Tag API for Claude Enterprise, the timestamp is `UpdatedAt` in C# and Go, `updatedAt` in Java and PHP, and `updated_at` in JSON.